Two provider blocks find their Claude API credentials in different ways when a person runs Terraform at a terminal. The `admin` alias names its organization-level profile through `profile`, while the block without an alias takes whichever profile is currently active. An `org:admin` login with `--profile admin` leaves `admin` active, which is wrong for that block in the beta `anthropics/anthropic` provider. The workspace login has to hold the active position, restored with `ant profile activate <profile>`.